Tomás set up automated workflows for his travel-booking startup a while ago, and he still checks every one of them at night. His head of operations says to let go, but he fears what he might miss. Anthropic's Founder's Playbook, a guide to building an AI-native startup, describes this as delegating the operational layer, and notes it can be as much a psychological challenge as a structural one. Launch-stage work was creating the systems. At the Scale stage the work has two steps: maturing the systems until they are fully trustworthy, then actually trusting them. The guide warns in both directions. Handing off too much, too fast, especially to AI-automated systems, means critical decisions get made without crucial context that only the founder can provide. Holding on too long can make the founder a bottleneck.